`Authentication failed` is all the log says. A used-car marketplace's listing rewriter on App Engine presents its Google identity to Anthropic, gets a `401` back, and the developer has already spent twenty minutes printing the response body in hope of more detail.

When a Workload Identity Federation (WIF) token exchange at `POST /v1/oauth/token` is refused this way, the `401` `authentication_error` response is opaque. The deny reason is shown elsewhere: on the authentication history page in the Claude Console, at `platform.claude.com/keys/workload-identity?tab=history`. Open that page and read why the exchange was denied. It also helps to decode the Google token inside the workload and confirm that `iss` is `https://accounts.google.com`, `aud` is `https://api.anthropic.com`, and `email` matches the federation rule. On the Google Cloud side, the most common cause is a missing `email` claim, fixed by requesting the token with `format=full`.